**Entering Claude Desktop on 3P values in your own management tool**

Some administrators want to type third-party inference settings for Claude Desktop into their own tooling. The in-app configuration window supports this with two templates under **Export** that carry only the schema. To assemble an MDM-installed profile in a profile editor, iMazing Profile Editor and ProfileCreator being examples, pick the `.plist` file named Profile Manifest. To fill in values in the management console for Group Policy or Intune, pick the `.zip` file named ADMX template.